"Are we ready for this?" The editor of a small trade magazine, Helen, keeps hearing that question about adding AI agents to her staff's work, and every answer so far has been a gut feeling.

The organizational checklist in Claude Academy's course "Building Effective Human-Agent Teams" replaces the guesswork with five readiness checks for multiplayer AI, where agents take part in a team's work:

1. Is what people and agents need open and searchable, rather than in private documents and DMs?
2. Is it written down who owns what, agents included?
3. Does every teammate have the tools for the job, agents too?
4. Can a rubric, a test, or a second agent check an agent's key work before a person sees it?
5. Is there a written north star, a clear goal everyone can point to?

Helen should put these to her staff before agents arrive.